A developer scripts a single non-interactive tuning round for a real-estate listing assistant. The script finishes quickly, and the results file is nearly empty. She had copied the background launch that works well in her interactive sessions.

The right way to launch the eval in the hill-climbing loop (`/claude-api hillclimb`, which improves an app against a fixed eval) depends on the kind of headless run. In a one-shot `-p` run, background work is stopped when the run ends, so the eval has to run in the foreground. A headless run has no conversation to keep free anyway. An SDK session that stays open is different: there the eval can be launched in the background as in an interactive session, as one `Bash` call with `run_in_background: true` and a `timeout` that covers the run. Her `-p` script needs the foreground.